Halfway through an afternoon of analysis, a neuroscience PhD student reaches a step that his workstation cannot handle. His department has a shared cluster, but he dreads stopping to write a job submission script and losing his place.

Anthropic's Claude Science handles this from the session he is already in. When a job needs bigger hardware, the app dispatches it to one of four kinds of destination: the lab's own GPU box, an SSH host, a SLURM cluster, or a serverless GPU account. SLURM is the scheduler on his department's cluster, and Claude Science auto-detects it and writes the batch directives, so he does not have to compose them by hand. A lab without a cluster could send the same job to its own GPU machine or its serverless GPU account instead.